**Comparing Zoom usage data sources by retention**

Calculating billable minutes for Zoom SDKs depends on data that is not all kept for the same length of time. The Minutes Calculation for Billing guide in the partner-built Zoom plugin (GitHub repository anthropics/knowledge-work-plugins) lists four data sources and a retention entry for each.

| Data source | Retention according to the guide |
|---|---|
| Session Quality API | 30 days |
| Reports API (meetings) | 12 months |
| Reports API (participants) | 1 month |
| Webhook events | Store your own |

The Session Quality API belongs to the Zoom Video SDK, which the guide describes as billed in participant-minutes, the sum of each participant's session duration. Its data is kept for 30 days.

The Reports API has two different periods. Meeting data lasts 12 months, the longest window in the table, while participant data from the same API lasts only 1 month. A developer can therefore still look up a meeting long after its participant data has passed its retention period.

Webhooks work differently. A webhook is an event notification, such as `meeting.ended` or `meeting.participant_joined`, that arrives at an endpoint the developer runs. The guide gives no retention period for these events and simply says "Store your own", so keeping them is the developer's job. It also recommends webhooks for real-time tracking, stating that they are more accurate than periodic API polling. The option that the guide favors for real-time accuracy is thus also the one whose history lasts only as long as the developer saves it.